**A `SessionStart` hook that installs a plugin's `node_modules`**

This `SessionStart` command hook, saved in a Claude Code plugin's `hooks/hooks.json`, installs `node_modules` into `${CLAUDE_PLUGIN_DATA}`, the directory that survives updates. It installs on first run and again after an update changes `package.json`. It is for plugins that must install their own Node.js dependencies, since Claude Code installs eligible ones automatically for marketplace-installed plugins.

```json
{
  "hooks": {
    "SessionStart": [
      {
        "hooks": [
          {
            "type": "command",
            "command": "diff -q \"${CLAUDE_PLUGIN_ROOT}/package.json\" \"${CLAUDE_PLUGIN_DATA}/package.json\" >/dev/null 2>&1 || (cd \"${CLAUDE_PLUGIN_DATA}\" && cp \"${CLAUDE_PLUGIN_ROOT}/package.json\" . && npm install) || rm -f \"${CLAUDE_PLUGIN_DATA}/package.json\""
          }
        ]
      }
    ]
  }
}
```